**We already manage standard Claude Desktop with a policy. Does the third-party (3P) version read from somewhere else, and will it obey our existing keys?**

It reads from the same places. Claude Desktop on 3P uses the same managed-configuration sources as standard Claude Desktop, such as `HKLM\SOFTWARE\Policies\Claude` on Windows or `/Library/Managed Preferences/com.anthropic.claudefordesktop.plist` on macOS.

Sharing the sources doesn't mean honoring every key in them. Keys scoped to standard deployments are ignored by Claude Desktop on 3P, with one exception: `forceLoginOrgUUID` is not ignored. If your existing policy sets that key, account for it when you plan the 3P rollout.